**Selecting the right files for a claude.ai import**

A claude.ai export can arrive as one `.zip` file or as several. When you import it into Claude Desktop on third-party (3P), pick the whole set in a single selection, and pick the files just as they were downloaded. Making the selection again this way is the fix when the import wizard rejects your choice with "That doesn’t look like a claude.ai export".